**Q: Streaming worked great in my notebook, so I figured I'd ship the same code. In production our Claude Managed Agents sessions can run for minutes and our request handler can't stay connected that long. Is streaming still the way?**

Not for that situation. Streaming needs your process to hold a server-sent events connection for the entire turn, which your handler can't do. When the agent might run for minutes and the handler can't keep a connection open, Claude Managed Agents gives you two better options.

One is polling: call `client.beta.sessions.events.list` in the Python SDK at an interval until the last event is `session.status_terminated`, or `session.status_idle` with `stop_reason.type == "end_turn"`. The other is the `session.status_idled` webhook, the production counterpart of polling. Streaming remains useful for watching the agent during development.